**How do I update Claude Desktop? Instructions mention "Check for Updates…" but my work laptop doesn't have that menu item.**

Normally you select **Claude > Check for Updates…** on macOS, or **Help > Check for Updates…** on Windows. A copy installed from the Microsoft Store is updated in the Store instead.

On a work machine, the missing item may be policy. Claude Desktop hides **Check for Updates…** when your organization turns off auto-updates. In that situation, ask your administrator for the update.